**Spec sheet for a fleet on Claude 4-series models: threshold compaction**

*What it is.* Threshold compaction has the Claude API summarize older conversation context automatically once a request's input tokens reach a set threshold. This sheet is for teams whose applications run on 4-series models and who want to know whether the feature is within reach without a model change.

*Release status.* The feature is in beta everywhere it is offered.

*4-series model support.* Five model IDs qualify:

| Family | Model IDs |
| --- | --- |
| Opus | `claude-opus-4-8`, `claude-opus-4-7`, `claude-opus-4-6` |
| Sonnet | `claude-sonnet-4-6` |
| Haiku | `claude-haiku-4-5-20251001` |

*Platforms.* Seven platforms carry the beta:

- Claude API
- Claude Platform on AWS
- Amazon Bedrock
- Amazon Bedrock (bedrock-runtime)
- Claude Models on Google Cloud (Google managed)
- Claude Models on Google Cloud (Anthropic managed)
- Microsoft Foundry

*Behavior by product.* A Messages API request has to opt in by adding a `compact_20260112` edit and sending the beta header `compact-2026-01-12`. Managed Agents works differently: compaction is always on there, and it compacts a session's conversation history so that the history fits the context window. A team running Managed Agents sessions has nothing to enable.

*Data retention.* Threshold compaction is eligible for zero data retention (ZDR), with the exception that restrictions apply to Covered Models. The results of server-side compaction come back in the API response and are round-tripped statelessly through it.